Fallback credit redemption (Claude API, beta) checks a retry on a fallback model against the request that was refused.

| Rule | Fields |
| --- | --- |
| Must match | `system`, `messages`, `tools`, `tool_choice`, `thinking`, `cache_control`, `output_config`, `mcp_servers`, `context_management`, `container` |
| Can change | `model`, `max_tokens`, `stop_sequences`, `stream`, `metadata`, `service_tier` |

The API compares the parsed requests, so key order and whitespace don't matter. Limited exceptions exist for `thinking` and parts of `output_config`, and a continued response adds an assistant message.